To find out whether your stored copy of an eligibility list is still the newest, you need one value: the identifier of the latest version. Anthropic assigns a fresh `id`, prefixed `elst_`, to each version, so a match means nothing has changed and a mismatch means the newest version differs from yours. An Anthropic-approved platform fetches that identifier by calling the Claude API's beta List Eligibility Lists endpoint, `GET /v1/user_profiles/eligibility_lists`, with the list's `policy` key and `limit=1`.